**How does Claude Platform keep track of Claude Code keys per engineer?**

*We're rolling Claude Code out with Console logins. Where do its keys live, and what if an engineer leaves?*

They live in a dedicated workspace named Claude Code. Anthropic creates it for you automatically, the first time anyone in your organization signs in to Claude Code with a Claude Console account. The workspace keeps Claude Code's API keys, usage and rate limits isolated from your other workloads. Every key in it is bound to the member who created it, so when that engineer is removed, their key stops working. That differs from legacy workspace keys, which have no owner and keep working after a user's removal.